Streamable HTTP and SSE are the two transports accepted by the beta MCP connector in Claude's Messages API. Whichever of them it uses, a Model Context Protocol (MCP) server must be publicly exposed through HTTP for the connector to reach it. Local servers that communicate over STDIO cannot be connected directly.